A medical director asks what she will see before she signs off on an AI-drafted recommendation about a provider's request, and what happens if she is not ready to agree.

Step 2 of the Decision & Notification subskill, part of the Prior Authorization Review Skill in Anthropic's anthropics/healthcare repository, covers that moment. Claude is told to display an assessment summary with six items: the recommendation (APPROVE/DENY/PEND), the confidence percentage, the policy ID and title, the criteria met count, the documentation gaps count and the rationale.

Claude then asks: "Accept this recommendation as the final decision? (Yes/No/Override)"

Each answer leads somewhere different. Yes proceeds with the recommendation. No exits and returns to the menu. Override changes the recommendation. The prompt fits the skill's rule that AI-generated recommendations require review and confirmation by appropriate professionals before becoming final decisions.